Printing Claude's words live in Python and then deciding whether to keep the exchange requires the finished message, because a safety classifier's refusal is known only at the end. A refused exchange loses its user turn and the user gets a notice, while a normal reply joins the history. The Anthropic Python SDK provides that finished message through `stream.get_final_message()`, and its `stop_reason` picks the branch.

```python
client = anthropic.Anthropic()
messages = [{"role": "user", "content": "Explain how a hash table works."}]

with client.messages.stream(
    model="claude-opus-5-6", max_tokens=1024, messages=messages
) as stream:
    for text in stream.text_stream:
        print(text, end="", flush=True)
    response = stream.get_final_message()

if response.stop_reason == "refusal":
    messages.pop()
    print("\n[Stopped. Please reword your message.]")
else:
    messages.append({"role": "assistant", "content": response.content})
```